**Editing chapters and remembering the author's preferences**

Two invented formats clutter a novel-writing app: one for telling the backend which lines of a chapter to change, and another for saving notes such as "this author dislikes semicolons." The developer would like to stop maintaining both.

Claude Platform has a tool for each job, and both are driven by commands. The Text Editor tool suits the chapter edits. It has a set of commands, a schema, and a reference implementation, which is working code the developer can start from when handling those commands. The Memory tool suits the saved notes. It has its own commands and uses a directory structure, and Anthropic describes implementation patterns for it.

In practice the developer replaces the chapter format with the Text Editor tool's commands and schema, then moves the author notes into the Memory tool's directory structure.